200 MB is the ceiling for the request body when you upload a new plugin version through the Claude Enterprise Plugins API. Go past it and the API answers `413`. Staying under the limit is not enough on its own, since the files must also satisfy the upload requirements that apply when a plugin is first created. A version that fails those checks comes back as `400` from `POST /v1/organizations/plugins/{plugin_id}/versions`.